**Q: My Agent Skill says to always filter out test accounts. I asked for a regional sales report and Claude's query included them anyway. Isn't mentioning a rule enough?**

A mention doesn't guarantee the rule gets applied, and it may not be prominent enough in your Skill. Possible fixes are:

- reorganizing the Skill so the rule stands out more
- using stronger language, such as "MUST filter" instead of "always filter"
- restructuring the workflow section

To choose among them, share your current `SKILL.md` with the Claude instance that helps you author the Skill and describe the miss: "The Skill mentions filtering, but maybe it's not prominent enough?" Apply its refinements, then test a Skill-loaded instance on similar requests.